A quality engineer holding a list of possible causes needs a plan, and the plan comes from knowing which check separates the candidates at the lowest cost. With a confirming test and a killing test attached to every entry, the engineer can run the cheapest discriminating test first rather than start at the top and proceed in order. The root-cause-capa skill in the Claude for Manufacturing plugin builds its candidate lists this way, ranking them by the strength of their evidence.